**I have `Read` rules, a hook on the `Read` tool, and the sandbox all hiding certain files. So if one of those files gets printed in my VS Code terminal, Claude can't see it, right?**

That assumption is wrong. In the Claude Code VS Code extension (2.1.339 or later), Claude can look up output from the integrated terminal, and none of those three controls filters that text. The extension masks likely secrets but can miss some.

If you rely on those controls to hide files, make Claude ask before it reads the terminal. Add an `ask` permission rule for the terminal tool, for example in `~/.claude/settings.json`:

```json
{
  "permissions": {
    "ask": ["mcp__claude-vscode__getTerminalCommands"]
  }
}
```